At a logistics company, product manager Rafael notices that each squad builds its own pop-up notices, side menus and sign-up screens from the same buttons and inputs, with different results. He wants to name the recurring arrangements so that the squads can share them.

The design-system skill in Anthropic's Design plugin calls these arrangements patterns, meaning common UI solutions that combine components, and it names four kinds. Forms cover input groups, validation and submission. Navigation covers the sidebar, tabs and breadcrumbs. Data display covers tables, cards and lists. Feedback covers toasts, modals and inline messages.

With these four headings, Rafael can group the sign-up screens under forms, the side menus under navigation, the shipment tables under data display and the pop-up notices under feedback.